**Finance asked me when the runtime clock runs with async tools. Is it only while the model is actively working?**

No, it follows the session's status. For Claude Managed Agents with async tools, runtime accrues the whole time the session is `running`, including stretches when the agent only waits for one of its scripts or for a call that the server runs. A call that waits on you accrues nothing once nothing else runs and the session is idle.

Watch for scripts that a refusal or an error left open. They accrue runtime while they work, and they can also accrue it while the server has paused them because the agent has a lot of unread output. A `user.interrupt` ends them.